**Q: How do I tell a Zoom Scribe batch job which files to read, and which storage does it pull from?**

That goes in the `input` object of `POST /aiservices/scribe/jobs`, the batch submission endpoint of Zoom AI Services Scribe. The Scribe API reference in the Zoom plugin gives `S3` as the `source` value in the current spec. The `mode` field takes `SINGLE`, `PREFIX` or `MANIFEST`, and the object also has `uri` and `manifest` fields. Glob patterns for including or excluding files go in `filters.include_globs` and `filters.exclude_globs`. AWS credentials for the input are set under these three fields:

```
auth.aws.access_key_id
auth.aws.secret_access_key
auth.aws.session_token
```